**`refresh_token` rotation on billing connections**

A `refresh_token` in Claude Platform OAuth (beta) works for one refresh. On a `billing:attribution` connection, which bills a customer's Claude organization for API requests, the refresh response contains a new `refresh_token` that takes over from the one submitted. Presenting the replaced token again more than 30 seconds later has a broad effect: the connection's tokens are revoked, and the access token currently in use goes with them.